**I put our backend repo in a Claude Tag bundle, but Claude acts as if it has no code in front of it. Did the grant fail?**

Probably not. In Claude Tag, a bundle is a set of access grants that applies to chosen workspaces and channels. Adding a GitHub repository to one makes that repository available wherever the bundle applies, but nothing gets cloned automatically. Each session begins with zero repositories checked out. Claude clones a repository only when the request mentions it by name, or when someone in the thread says which one to add. In your current thread, just tell Claude which repository to use. Going forward, ask your team to name the repository in the opening message of any code task.